# Worked example: from an Outlook thread to a deck and a memo

An analyst on a Max plan has signed in with her Claude account and has cross-app mode enabled in the Claude for Excel, PowerPoint, Word and Outlook add-ins. Her model, her deck, a Word document for the memo and the relevant email thread are all open. In her Claude settings she has enabled two Skills, one that enforces her team's modeling conventions and one that matches the team's slide template.

**Email to model.** She asks Claude to pull the figures from the email thread into the open Excel model. Skills enabled in Claude settings apply during cross-app tasks, and Claude uses each one in the right app, so the modeling-conventions Skill applies here.

**Model to slides.** Next she asks Claude to put the model's numbers on a PowerPoint slide and to update the deck's chart with the latest Excel figures. Claude now uses the slide-template Skill. She pastes nothing and explains nothing again, because Claude carries the context forward and already understands the structure and key outputs of the model they were building.

**Model to memo.** Her request for an investment memo in Word draws on the same workbook data.

**The attachment.** The email has a letter of intent attached. With that letter opened in Word, the Outlook thread is already loaded as context.

The other directions work too. She could have Claude summarize a Word document into slides or populate a spreadsheet from a presentation's content.